On the day Access Transparency is enabled, a developer at an architecture-software firm schedules her first log check and gets only `404` responses with exit status `3`. She suspects a wrong URL.

The result is expected. An organization's transparency log (beta), the signed, append-only record of Access Transparency events, is created when Anthropic records the first such event for that organization. Until then every transparency log endpoint returns `404`, and `axt-verify`, Anthropic's open-source verifier, ends with status `3`, meaning the run could not complete.

She can leave the schedule in place and watch the Compliance API's Activity Feed. Once the feed first shows an Access Transparency event, a clock starts. If the endpoints still return `404` more than a few days later, she should escalate. This holds whether or not the event carries a `transparency_log_leaf_index`, the field giving its position in the log.